A podcast transcription service has used one Claude Platform workspace for a year. Its lead developer plans to attach the company's own encryption key there and assumes that everything already stored would move under that key.

That assumption is wrong. When a customer-managed encryption key (CMEK) is attached to a workspace, the data already in the workspace stays under Anthropic's key. A new workspace is therefore the ideal target. The workspace must also be one that retains data.

The developer picks a new, data-retaining workspace and attaches the key through the Admin API, using an access token with the `org:admin` scope. In the Python SDK, with the workspace ID and the registered key's external key ID:

```python
client = anthropic.Anthropic()

workspace = client.organization.workspaces.update(
    "<workspace-id>", external_key_id="ekey_<id>"
)
```

Attaching can't be undone.